A product designer, Noor, has dropped dozens of mockups and spec documents into one Claude Code session that connects directly to the Claude API. Partway through a request, this line appears, and she starts hunting for files to remove:

```text
Request too large (max 32MB; 20.1MB of about 33.4MB is images or documents).
```

She can wait a moment before doing that. Claude Code measured the conversation after the API rejected it and found that images or documents pushed the request over the API's 32MB limit on the raw request body. In this case Claude Code retries with them stripped. The measured wording appears only when the request went straight to the Claude API and the API rejected it; through a proxy, gateway, or cloud provider she would see a general `Request too large (max 32MB)` message.